Prompt caching is a Claude API feature for repeated context, meaning content that is sent unchanged in many requests. A typical case is a large document, for example 50KB of text, placed in the `system` prompt and reused from one call to the next. Once that content is cached, later requests pay less for the cached portion. In the TypeScript SDK the feature is enabled with the `cache_control` parameter on `client.messages.create`.